An architecture-firm assistant has a router that scores every message and picks `claude-sonnet-5-6` or `claude-opus-5-6`. Conversations share one long building specification, yet cached reads fall to zero whenever the router changes its mind.

The prompt cache is kept per model, so a prefix cached for one model is not available to another. Cache diagnostics on the Claude API confirms the cause: send the previous response's `id` as `diagnostics.previous_message_id`, and the response reports `cache_miss_reason.type` as `model_changed` when `model` differs from the previous request. Routers, A/B tests and fallbacks all produce this result.

The remedy is to hold `model` constant within a cached conversation. The router can still run, but it should choose once when the conversation begins, save the choice, and reuse that model ID for every later turn. Both models support cache diagnostics.